**Q: I've looked over Claude's edits in VS Code and they're good. Do I now have to leave the chat to commit them and make the PR myself?**

You can stay in the conversation. Once you're done reviewing in the Claude Code VS Code extension, ask Claude to commit the edits or to open a pull request. Type the request in the prompt box at the bottom of the chat panel like any other prompt, for example "commit these edits" or "open a pull request."

For a last look first, run **Claude Code: Review Session Changes** from the Command Palette. It shows a read-only diff of files Claude edited in the session, though it can omit some files, such as those changed only by shell commands.